To get a warning about `rm -rf` commands, or to keep `console.log` out of TypeScript files, a Claude user can state the wish in ordinary language and have it turned into a rule. The Hookify plugin does this when the instruction is passed to its `/hookify` command, as in `/hookify Warn me when I use rm -rf commands` or `/hookify Don't use console.log in TypeScript files`.